**Q: Could someone paste a curl command for switching off a federation rule in one workspace? Also, what goes in the Authorization header?**

This calls the Claude API's beta Remove Federation Rule Workspace endpoint, which disables a workload identity federation rule for one workspace:

```bash
curl https://api.anthropic.com/v1/organizations/federation_rules/$FEDERATION_RULE_ID/workspaces/$WORKSPACE_ID \
    -X DELETE \
    -H 'anthropic-version: 2026-10-21' \
    -H "Authorization: Bearer $ANTHROPIC_API_KEY"
```

Set `FEDERATION_RULE_ID` to the rule's ID and `WORKSPACE_ID` to the ID of the workspace. Don't be misled by the variable name `ANTHROPIC_API_KEY`: the bearer token has to be an OAuth access token with the `org:admin` scope, obtained from `ant auth login --scope org:admin` or from a workload identity federation rule. An Admin API key is not accepted.